A coding bootcamp instructor is preparing one handout that shows students in three language tracks how to get fixed-shape JSON from Claude. Her draft uses a single class name in every column, and that is the mistake.

The feature is structured outputs, which make the response follow a JSON schema. The class that wraps a raw schema is capitalized differently by SDK. PHP writes the acronym in capitals, `JSONOutputFormat`, and builds it with `with(schema: ...)`. Rust capitalizes only the J, `JsonOutputFormat`, and builds it with `new(...)`. Ruby can skip the class and use a plain hash with `type: "json_schema"`.

```php
JSONOutputFormat::with(schema: $schema)
```

```rust
JsonOutputFormat::new(schema)
```

```ruby
{ type: "json_schema", schema: schema }
```

In these lines the schema variable is an associative array in PHP, a `json!` value in Rust and a hash in Ruby. Each result becomes the `format` of the output config.